**Isn't a `max_tokens: 0` warm-up always a harmless extra?**

*Our Claude API service never goes quiet, and I was going to add one anyway.*

It carries a cost, and with your traffic it buys nothing. A pre-warm call writes the prompt cache and is billed the normal cache-write charge. When traffic is continuous, meaning requests arrive no more than the TTL apart, the first real request warms the cache and every request after it hits that entry. The TTL is the cache entry's lifetime, 5 minutes by default. A separate warm call in that situation is a pure extra write, so skip it. Scheduled re-warms only become relevant when your traffic has gaps longer than the TTL.